After a laptop reboot, a developer at a craft brewery reopens his editor, a few terminal tabs and the containers for an order-tracking app. Which tab should talk to the brewery's self-hosted Claude Managed Agents server, and is last week's setup still in effect?

He picks one terminal, keeps it for that server, and sets the base URL there before running the `ant` CLI:

```bash
export ANTHROPIC_BASE_URL=https://cma.example.com
```

The value must be the URL that he gave to `cma-server-admin login`. Last week's export doesn't carry over, because every new terminal needs the same command. Skipping it lets `ant` send requests, with any keys or secrets in them, to `api.anthropic.com`.

His containers and his coding assistant belong in other tabs. Both `docker compose` and Claude Code read `ANTHROPIC_BASE_URL`, so neither should run in the terminal reserved for the server.